**The life of one note, from first draft to removal**

Follow a single project note that Claude keeps between sessions. Claude makes the file with `create` and reads it in a later conversation with `view`. Updates go through `insert` or `str_replace`, a better file name comes from `rename`, and `delete` removes the note once the project ends. Each step touches a file under `/memories`, and the storage behind that directory is controlled by the developer's implementation. This client-side Claude API feature is the memory tool.